**A final response that should be thrown away**

Most turns that span several Claude API requests finish with the client appending the last blocks to the `assistant` message it has been building. One uncommon outcome reverses that step: the response stays out of the conversation history, and the application executes none of the tool calls it contains. Code that handles the end of a turn in the Resumable Messages beta should therefore look for this case before appending anything. Its name is `schema_enforcement_failed`.